**Claude model IDs by Anthropic PHP SDK version**

`claude-opus-4-7` gained support in the Anthropic PHP SDK with 0.16.0 (2026-04-16), and `claude-opus-4-8` followed in 0.25.0 (2026-05-28). Both `claude-mythos-5` and `claude-fable-5` were added in 0.28.0 (2026-06-09). `claude-sonnet-5` came in 0.33.0 (2026-06-30), and `claude-opus-5` in 0.40.0 (2026-07-24). Claude Opus 4.1 was marked as deprecated by version 0.26.0, released on 2026-06-05.